**Is there a Go call that shows which Slack workspaces my organization has under ClaudeTag? I don't have any IDs to start from.**

Yes. The Anthropic Go SDK has a `List` method on the beta service `client.Beta.Organization.ClaudeTag.SlackWorkspaces`, and it takes no ID argument. Give it a context and an `anthropic.BetaOrganizationClaudeTagSlackWorkspaceListParams` value.

```go
var params anthropic.BetaOrganizationClaudeTagSlackWorkspaceListParams
page, err := client.Beta.Organization.ClaudeTag.SlackWorkspaces.List(ctx, params)
```

The SDK sends GET /v1/organizations/claude_tag/slack_workspaces. The result is `*pagination.PageCursor[anthropic.BetaClaudeTagSlackWorkspace]`, a cursor-paginated page, returned with an `error`. Its element type, `anthropic.BetaClaudeTagSlackWorkspace`, is the one that `SlackWorkspaces.Get` and `SlackWorkspaces.Update` return as a pointer for a single workspace.